Claude Code Action's contributing guide, in the anthropics/claude-code-action repository, covers Docker under its Common Issues heading. It says to make sure Docker is running before using `act`. Docker is one of the project's prerequisites, listed for running GitHub Actions locally. The guide offers this command as the way to check:

```bash
docker ps
```